**Is `"auto"` still the safe choice for `inferenceGatewayAuthScheme` in Claude Desktop? I assumed it was the default anyway.**

No on both counts. The default for `inferenceGatewayAuthScheme` is `bearer`, and Claude Desktop v1.40609.0 (2026-08-27) deprecated the `"auto"` value. You have two ways to clean it up: set the key to `"bearer"`, or remove the key so that the default takes over.

`"auto"` was accepted until October 7, 2026, 12:00 PM Pacific Time. After that cut-off the app reports the value as invalid and applies the default, so a configuration left unchanged ends up on `bearer` with an invalid value reported against it.